**Questions and answers about Domain Driven Design in the Claude marketplace**

*What kind of item is Domain Driven Design?*
It is a plugin, and it has its own listing among the plugins in the Claude marketplace on claude.com.

*Did Anthropic build it?*
The listing credits someone else as the maker. Its "Made by" line names Lex from SigmaStudioz. Anthropic's name shows up in a separate label, "Anthropic verified", which the listing displays alongside the plugin's title and description.

*What does "Principal Driven Domain Design" refer to?*
That is the phrase with which the Domain Driven Design plugin's description opens. The plugin is titled Domain Driven Design, and the listing uses "Principal Driven Domain Design" to introduce what it provides.

*What does the plugin say it provides?*
According to its listing, it offers four things: principal-level domain architecture, reusable engines, module gap tracing, and explicit agent handoffs.

*Does the description mention agents?*
Yes. The final item in the list is "explicit agent handoffs", which follows module gap tracing.

*Which Claude marketplace plugin from SigmaStudioz lists module gap tracing and reusable engines?*
Domain Driven Design, made by Lex from SigmaStudioz and marked "Anthropic verified", lists both, together with principal-level domain architecture and explicit agent handoffs.